Claiming monthly API credits, the Claude Platform credits included with Max, Ultra, and Team plans, requires a role in two places. On the Claude plan, the person must be the subscriber (Max or Ultra) or a Primary Owner or Owner (Team). In the Claude Console organization that is being linked to receive the credits, the same person must hold the Owner, Admin, or Billing role.